An event-ticketing support bot needs to prove its identity when it finishes connecting a concert venue's Claude organization. The developer plans to list several audiences in one signed token so that it fits every recipient.

That token won't do for Linked billing, the Claude Platform OAuth beta feature that lets the venue pay for its Claude API requests. The client assertion, which is the identity-provider JWT that the back end sends to `auth.claude.com`, must have exactly one audience: the **Expected audience** on the OAuth app's **Client authentication** tab.

The JWT goes in the file that `CLIENT_ASSERTION_FILE` names, and Python code for the exchange reads it from there:

```python
import os
from pathlib import Path

assertion_file = Path(os.environ["CLIENT_ASSERTION_FILE"])
fields = {
    "client_assertion_type": "urn:ietf:params:oauth:client-assertion-type:jwt-bearer",
    "client_assertion": assertion_file.read_text().strip(),
}
```

These two fields join the code, the PKCE code verifier, the redirect URI, `grant_type` and `client_id` in the request body.